# Rollout memo: preparing claude.ai projects for reporting by tag

**To:** Platform and finance operations
**Subject:** What to settle before the first billing month

We plan to report Claude spend by project tag through the Usage and Cost Analytics API. A project tag is a label on a claude.ai project, made of a key and a value; ours is `cost_code`, with values such as `CC-4410`.

**Eligibility.** Grouping by project and grouping by project tag are beta features. They are open only to Claude Enterprise organizations that have access to project tags, so confirming that access is the first task.

**Order of operations.** Tags go on before work begins. Each piece of usage is attributed to the value its project held at the moment the usage occurred. Setting, changing or removing a tag afterward leaves earlier usage where it was, so a project tagged on the tenth doesn't bring its first nine days under that code. New projects should get their `cost_code` at creation, either in claude.ai or through the Admin API.

**Request windows.** A request grouped by project, by tag or by both can span at most 31 days. That figure also holds when the request is filtered, uses `1d` daily rows or goes to the usage endpoint for tokens. Monthly pulls fit, and quarterly views must be assembled from several requests. Check the separate limits before using shorter time buckets or other dimensions.

**Upgraded projects.** Teams that upgrade a project to the new projects experience may see it reported under two IDs, and so in two rows. Our billing table must allow more than one ID per project.